**Decision guide: choosing a cost control for the unified Claude experience**

Claude Enterprise pricing remains usage-based under the unified Claude experience, which joins Claude chat and Claude Cowork. Depending on the task, agentic work can consume more tokens than a quick chat, and Claude Enterprise admins have four controls for managing that usage. The right one depends on what the admin wants to limit.

| Goal | Control | What it does |
|---|---|---|
| Hold the experience to certain model families | Efficient mode | Keeps the unified Claude experience on Sonnet and Haiku models |
| Vary model access by role | Model entitlements | Set which models each role can use |
| Cap spending | Spend limits | Apply at the organization, group, and member level |
| Let a group share one allowance | Pooled group budgets | Give a group one shared monthly amount to draw from |

The first two controls concern models, and the last two concern money. Efficient mode is the new one: it was introduced with the unified experience. An admin who wants different roles to reach different models would look to model entitlements. For a ceiling on one person, the member-level spend limit fits, whereas a pooled group budget suits a team drawing on a common monthly amount.

Model costs also bear on the decision. Anthropic said in October 2026 that its newest models are more efficient than their predecessors. By its figures, when billed through usage, Claude Opus 5.5 costs 40% less to run than Claude Opus 5 on typical workloads, and Claude Sonnet 5.5 costs up to 30% less than Claude Sonnet 5 for most work. The Sonnet figure is an upper bound ("up to"), so it is not a flat discount.